# Matching request hook rules to how a server routes requests

The self-hosted Agent Proxy for Claude Code can run a request hook, an executable named `request` that reads a request before Anthropic checks it and then passes, blocks, or answers it. A hook rule holds only if it describes the request the way the destination server routes it. That can fail in four ways.

**Override headers.** A server can take its method or path from a header such as `X-HTTP-Method-Override` or `X-Original-URL`. When a hook rule depends on method or path, or a Claude Tag bundle has method or path limits, strip the override headers that the server honors. For example, list `X-HTTP-Method*`, `X-Method-Override`, `X-Original-*`, and `X-Rewrite-URL` in the `SELF_HOSTED_AGENT_PROXY_STRIP_HEADERS` environment variable.

**The `_method` parameter.** Some hosts honor a parameter named `_method`. For such a host, the rule has to follow how that particular server reads the parameter.

**Host names.** The hook receives the host name or IPv4 address that the client sent. A rule written for `git.example.com` covers that one name. To make a block cover the server itself, pass only the hosts you list and block all others.

**Encoded targets.** Paths and queries reach the hook still percent-encoded. Before it routes a request, a server can decode the target, drop dot segments, repeated slashes, or `;` parameters, or ignore letter case. A hook can handle this in either of two ways. It can match the form that the server routes on and block any path that is still encoded after one decode, or it can pass only the targets it lists and block the rest.